`any_address` and `listed_addresses_only` are the two values of `enforcement.admin_access.type`, which the Claude Admin API's IP allowlist endpoints (beta) return while the allowlist is on. They describe where the allowlist's managers, such as admins or owners, can open the settings page to repair a bad write. With `any_address`, any address works if the page is available to your organization, and you should test this from outside the list before depending on it. With `listed_addresses_only`, only an address on the list works. A credential able to replace the list offers a second repair route from a still-listed address. Contact Anthropic support when both routes fail.